Songs kept going missing at a community radio station. Its playout assistant was asked to queue a track, lower the studio mic and log the change, and the developer's code handled only the first tool call in each Claude API response.

By default, Claude may request several tool calls in a single response. Code built to process one action at a time can cap that through `tool_choice`, the setting that controls when Claude uses tools:

```json
{"type": "auto", "disable_parallel_tool_use": true}
```

With this flag, Claude uses at most one tool per response. Any `tool_choice` value can carry it. The `any` and `tool` types, however, return a 400 on Claude Fable 5.1 and 5.2, Claude Mythos 5.1 and 5.2, Claude Opus 5.5 and 5.6, and Claude Sonnet 5.5 and 5.6, so on those models the station pairs the flag with `auto`.